Before moving a museum audio-guide backend to Claude Opus 5.6, its maintainer searches for every place where the code writes the opening of Claude's reply. Such prefills on the last assistant turn return a 400 error on Claude 4.6 and later models and on Claude Mythos Preview, so each one needs a replacement.

Sorting them by purpose helps, because prefill had five common uses on the Claude API, each with a migration path:

- Controlling output format: ask for the structure, or use structured outputs.
- Eliminating preambles: instruct Claude in the system prompt to respond directly.
- Avoiding bad refusals: prompt clearly in the `user` message.
- Continuing partial responses: quote the interrupted text in a user message, or retry if an error-handling retry has no UX penalty.
- Context hydration and role consistency: put reminders in the user turn, or hydrate through tools or context compaction.